While wrapping Anthropic's key listing in a small internal tool, a backend developer is writing a function signature and wonders which arguments he must force callers to supply.

None of them. On the Claude API's List API Keys endpoint (`GET /v1/organizations/api_keys`, a beta organization endpoint), every query parameter is optional. There are eight:

- `after_id` and `before_id`, cursors for moving between pages
- `limit`, the number of items per page
- `created_by_user_id`, `key_types[]`, `principal_ids[]`, `status` and `workspace_id`, which filter the results

He can therefore give each argument a default of "not set" and add it to the query string only when a caller provides it. A bare request with no parameters is valid, although admin API keys appear only when asked for through `key_types[]`.